**The "is out of date" footnote**

The "is out of date" footnote sometimes appears under Claude Tag's reply to `@Claude connect` even though the reply does contain a pairing code. It refers to the workspace's install of the Claude Slack app. A Slack workspace admin clears it with the same steps that fix the blocking out-of-date error: reinstall the app over the existing one without uninstalling, approve Slack's consent screen, and run `@Claude connect` again.